**Q: Claude opens fine in Outlook, but it can't search my mail, read an attachment, or edit the draft I have open. What should I check?**

Check a version number, because those three symptoms in Claude for Outlook are associated with version 137 or earlier of certain browser components. In Outlook on the web, look at your browser. With Chrome or Microsoft Edge at version 137 or earlier, Claude may be unable to search your mailbox, read attachments, or change an open draft.

In Outlook on Windows, look at the Microsoft Edge WebView2 Runtime, the component that Outlook uses to show add-ins. The same limits can appear when it is at version 137 or earlier. Separately, search needs a one-time approval to read your mailbox, which in some organizations only an administrator can give.